**I'm reviewing a colleague's Zoom Team Chat integration. My notes say messages should be cleaned, JIDs checked and secrets kept out of the code. Does that match what the Zoom plugin advises?**

It matches. The build-zoom-team-chat-app skill, in the Zoom plugin from Anthropic's knowledge-work-plugins repository, includes all three in its security best practices. To sanitize messages, limit them to 4096 characters and remove control characters. JIDs, the address-like identifiers used in chatbot fields such as `to_jid`, should be validated by checking that they have the format `user@domain` or `channel@domain`. Credentials belong in environment variables and should never be hardcoded. The same list has two more items for your review: verifying webhook signatures through the `x-zm-signature` header, and HTTPS for production webhooks.